# Troubleshooting: after restarting an updated self-hosted Agent Proxy

This entry covers Claude Code's self-hosted Agent Proxy on a VM, just after `sudo systemctl restart agent-proxy`.

**A runner exited.** Two cases are known. A runner that starts while the proxy is restarting can fail to register and then exit. A runner can also exit, interrupting its sessions, when the proxy's downtime exceeds the runner's lease.

**You aren't sure that the proxy is healthy.** Request `/readyz`, which should print `200` within about 30 seconds of the restart:

```bash
curl -s -o /dev/null -w '%{http_code}\n' http://127.0.0.1:8081/readyz
```

Next, run `doctor` as the proxy's account. Three lines need a check mark: `pinned version:`, `API:`, and `proxy on this machine`.

```bash
sudo -u agent-proxy -H /var/lib/agent-proxy/.local/bin/claude self-hosted-agent-proxy doctor --key-file /etc/agent-proxy/agent-proxy-key
```

**A check fails.** Confirm how you invoked the commands. `claude self-hosted-agent-proxy download` and `doctor` should share one key file and the same corporate egress proxy settings. Where the proxy's systemd unit sets `XDG_DATA_HOME`, each of them needs `env XDG_DATA_HOME=<path>` placed after `-H`.

**The checks pass, and you use optional features.** Each feature has its own test:

| Feature | Check after the update |
|---|---|
| Request hook | Repeat steps 4 and 5 of the request hook installation |
| Anthropic-managed git | Push to a throwaway branch from a session |
| Blocks on dangerous cloud calls | Find an `agent_proxy_dangerous_cloud_calls_blocked` line in the proxy's log after the restart |

**You want to clean up the disk.** Wait. The old Claude Code and the old proxy version stay on disk until a runner's session has worked through the updated proxy.